**Q: How much headroom do I leave below 100,000 tokens when setting a compaction trigger on Claude Haiku 5.5? Could I just use 99,000?**

That leaves too little room if your turns are large. Compaction at a token threshold on the Messages API runs at the first request whose whole prompt has already reached the trigger, so that prompt can be over the trigger when the summary is written.

In Anthropic's October 21, 2026 test on Claude Haiku 5.5, each user turn added 10,000 tokens of filler. The summary was written from the triggering prompt plus 44 tokens, and the total ran up to 7,269 tokens past the trigger. A 90,000-token trigger produced a largest prompt of 97,269 tokens, under the 100,000 tokens above which long context prices apply. The same overshoot on 99,000 would cross that line.